**Finite seat pools and unaccepted invites**

A finite seat pool is a limited number of seats on a Claude Enterprise plan, and unaccepted invites count against it. Each invite in the `pending` state holds one seat even though the recipient has not joined. The seat is freed in either of two ways: the invite is withdrawn, which the Admin API can do, or the invite expires. This rule applies only to plans that have such a pool. On a plan without a seat pool, an invite consumes nothing.